**Valid values for `CLAUDE_CODE_PROJECT_DIR_NAME`**

`CLAUDE_CODE_PROJECT_DIR_NAME` names the directory for a Claude Code session's transcripts and auto memory (v2.1.234 or later, with `CLAUDE_CONFIG_DIR` also set). It accepts 1-64 letters, digits, hyphens, or underscores, and not a Windows device name such as `con`. Any other value is ignored, and Claude Code uses the name derived from the working directory path. Set it in the shell environment that starts `claude`: it is read once at startup from there, so an `env` block in a settings file can't supply it.